A long list of orders can be looped over and filtered down to a few matches by code, with only those matches returned to Claude. The tokens then follow the size of the script's final output, while the intermediate results stay with the script in the code execution container. Loops, filters and branches are all available to that script. The Claude API pattern that produces this cost behavior is programmatic tool calling (PTC).